Reaching a host service from a session's container can fail under rootless Docker in the self-hosted sandbox demos of anthropics/claude-quickstarts. The remedy has two parts. Code in the container should address the host as `host.docker.internal`, and `start.sh` has to be launched with a host mapping for that name:

```sh
SANDBOX_DOCKER_RUN_ARGS="--add-host=host.docker.internal:host-gateway" ./start.sh
```

The `--add-host` option is passed in through the variable `SANDBOX_DOCKER_RUN_ARGS`.